Reviewing his `gh` hosts file on WSL2, Marcus notices that months ago he pasted the token a second time into a comment. His masking pattern for Claude Code's sandbox catches the real field but skips the comment, so the secret is still visible.

Setting `maskDuplicates` to `true` on the `mask` entry in `sandbox.credentials.files` closes the gap. This Boolean, `false` by default, also replaces verbatim copies of each masked value elsewhere in the file.

```json
{
  "path": "~/.config/gh/hosts.yml",
  "mode": "mask",
  "extract": "oauth_token:\\s*(\\S+)",
  "maskDuplicates": true,
  "injectHosts": ["api.github.com"]
}
```

Claude Code matches raw substrings, so the option should be reserved for long, high-entropy secrets such as his token. It is consulted only when `extract` or `decode` is set on the entry. On macOS the masked file is unreadable in the sandbox instead.